**Q: I just started using Claude Code and someone told me to type `/diff`. What does that do, and do I need to install something?**

There is nothing to install. `/diff` comes from the `diff` mod, a plugin built into Claude Code. A mod is a plugin whose behaviour lives in a hooks module, and the source for this one is published in the anthropics/claude-code repository under `mods/diff`.

Typing `/diff` opens a pane beside the transcript with the session's uncommitted changes. Each changed file gets one row, and every file's hunks (the blocks of changed lines) appear beneath the list. Running `/diff` again closes the pane. Each toggle is recorded in the transcript as `Diff panel shown` or `Diff panel hidden`.